**`ListConnectors` said "No installed connectors found". So nothing is connected, and estate-and-tax-brief should report that?**

That conclusion is one the skill rules out. The estate-and-tax-brief skill in Anthropic's Claude for Financial Advisors plugin warns that `ListConnectors` can answer "No installed connectors found" even in a session with several live, working connectors. In some clients it renders a user-facing card rather than returning data at all. An empty result therefore means unknown, never "nothing is connected"; in the skill's words, the tool "explains a gap, it never establishes one". When a system's tools aren't in Claude's own tool list, the skill tells Claude to run `ToolSearch` by the system's own name and use the tool names that come back.